Each Monday a new engineer takes over the pager at a logistics company, and the team lead is tired of piecing together last week from scattered threads.

Routine 1 in Anthropic's oncall-kit covers this. It is the weekly handoff, a read-only standing instruction from `templates/routines.md` that a human pastes into the incident channel:

```
@Claude every {{Monday at 8am {{TZ}}}}, run the handoff skill from the repo
for the past week and post the result here.
```

The routine sets only the time and place. The handoff skill, a markdown instruction file in the repo, determines how the handoff is written. The double braces mark placeholders for the team's day, hour and timezone; without a timezone the schedule defaults to UTC. Because the routine is read-only, it belongs among the first the lead installs. Claude then runs the skill over the past week and posts the result in the channel.